**Does Claude in Excel only see one sheet at a time?**

*Question:* I've built financial models for years, and mine have formulas nested inside formulas plus tabs that feed other tabs. I assumed Claude in Excel could only handle the sheet I'm looking at. Am I right?

*Answer:* That assumption is mistaken. Claude in Excel, Anthropic's product for using Claude with Excel (also called Claude for Excel), understands the entire workbook. Its understanding reaches from nested formulas, where one function sits inside another, to dependencies across multiple tabs, where values on one tab rely on cells on another. A summary tab that pulls from an inputs tab through layered formulas is part of the workbook structure that Claude in Excel understands.